A read-only mount is how a session's files leave their volume during a Docker Compose restore of self-hosted Claude Managed Agents. Split the volume name, `<project>-ws-<session-id>`, into the shell variables `project` and `session`. The `docker volume inspect` check runs first, and `&&` lets the copy proceed only if it succeeds. A container, removed afterward by `--rm`, then runs `tar` from the `$project-sandbox` image:

```bash
docker volume inspect "$project-ws-$session" >/dev/null &&
docker run --rm --pull never --user 0 --entrypoint tar \
  --mount "type=volume,source=$project-ws-$session,target=/workspace,readonly" \
  "$project-sandbox" -C /workspace -cf - . > "workspace-$session.tar"
```

Treat the resulting archive as untrusted agent output.